**Client SDK criterion for the MCP Registry**

A client SDK for the MCP Registry is a library that makes it easy for clients and sub-registries to integrate with the registry API, which exposes metadata about Model Context Protocol (MCP) servers. The charter of the MCP Registry Working Group counts it as a success criterion that at least one such SDK is available for registry consumers. The SDK may be either generated or maintained, and the minimum number that the criterion requires is one.